**Exercise: put a Claude Managed Agents script in order (Python)**

Four fragments of a script have been shuffled. Arrange them so that the script runs.

```python
# A
session = client.beta.sessions.create(
    agent={"type": "agent", "id": agent.id, "version": agent.version},
    environment_id=environment.id,
    async_tools={"type": "enabled"},
)
print(session.id, session.status)

# B
import anthropic
client = anthropic.Anthropic()

# C
environment = client.beta.environments.create(
    name="my-dev-env",
    config={
        "type": "cloud",
        "networking": {"type": "limited", "allow_package_managers": True, "allow_mcp_servers": True},
    },
)

# D
agent = client.beta.agents.create(
    name="Coding Assistant",
    model="claude-opus-5-6",
    tools=[{
        "type": "agent_toolset_20260401",
        "default_config": {"enabled": True, "permission_policy": {"type": "auto"}},
        "configs": [
            {"name": "web_fetch", "enabled": False},
            {"name": "web_search", "enabled": False},
        ],
    }],
)
```

**Solution: B, C, D, A.**

B leads because the other three fragments use `client`. It needs `pip install anthropic` beforehand. The empty constructor looks for `ANTHROPIC_API_KEY`, `ANTHROPIC_AUTH_TOKEN` or an `ant auth login` profile, so no key appears in the file. An explicit `api_key=` argument is for the case where a specific key must be injected.

C creates a cloud environment with limited networking, in which package managers and MCP servers are allowed. Its ID has the prefix `env_`.

D creates the agent. A session cannot be opened without an agent that already exists, so D must come before A.

A is last because it joins the two earlier objects: `agent` receives a reference to the agent and `environment_id` receives the environment's ID. Once the call returns, the session's `id` and `status` are available to print.

A run therefore rests on three create calls: one for the environment, one for the agent and one for the session. In production only the session call belongs in the request path.